The `timeout` argument of `anthropic.Anthropic` sets the request timeout for Claude API calls made through the Anthropic Python SDK. In its simple form it takes a float, which is read as a number of seconds. When no value is given, the SDK uses its default of 10 minutes. The client below has a 20-second timeout.

```python
import anthropic

client = anthropic.Anthropic(timeout=20.0)
```